**Do I need a version header to list RBAC group members?**

*Question:* Version header on the RBAC group members call: required or not? And what value?

*Answer:* It is optional. The beta List RBAC Group Members endpoint of the Claude API accepts an `anthropic-version` header whose value is a string, and Anthropic's example request sends `2026-10-21`. With that header included, a call looks like this:

```bash
curl https://api.anthropic.com/v1/organizations/rbac_groups/$RBAC_GROUP_ID/members \
    -H 'anthropic-version: 2026-10-21' \
    -H "Authorization: Bearer $ANTHROPIC_API_KEY"
```

Here `$RBAC_GROUP_ID` is the ID of the RBAC Group you are listing. Note that the RBAC Groups API, this endpoint included, is offered only to Claude Enterprise organizations.